**Session is idle, so can I download and delete right away?**

*On our self-hosted Claude Managed Agents server, my script waits for idle, grabs the agent's files, and deletes the session. Idle means everything is saved, doesn't it?*

It doesn't. A session may reach idle while the server has yet to store its outputs, and deleting the session removes those outputs. After the agent's turn ends, work in this order:

1. Wait for the outputs to sync, signaled by the `session.files_synced` event.
2. Check for errors by listing `session.error` events.
3. List the files and download them.

Delete only once you hold every file. The Files API is in preview on self-hosted servers, and these requests use the betas `managed-agents-2026-04-01` and `self-hosted-files-2026-12-09`.